To spot declined requests, a language-tutoring app searches its agent's replies for phrases such as "I can't help with that." The agent runs on Claude Managed Agents. The search flags harmless role-play lines, and it misses turns that ended with no such sentence.

Text matching looks in the wrong place. When a safety classifier declines a request, which is called a refusal, Claude Managed Agents ends the turn, idles the session, and reports the refusal through the `session.status_idle` event. The app should read that event and treat the turn as refused when `stop_reason.type` or `stop_details.type` equals `refusal`, since either field can be the only sign.

Claude declining in its own words is a different kind of decline, and it arrives as ordinary text. If the tutoring agent uses async tools, later `session.status_idle` events can repeat a refusal that was already reported.